The `journal-entry-prep` skill in Anthropic's Finance & Accounting plugin has a pre-approval checklist with several items on how a journal entry is described, coded and supported. The reviewer confirms that the description is "clear, specific, and sufficient for audit purposes" and that department, cost center or project coding is correct. The reviewer also verifies that the treatment is consistent with prior periods and accounting policies, and that supporting documentation is complete and referenced.